Archiving or deleting a failed session is the first step when you want to switch repositories after a session fails to start on a Claude Code self-hosted environment, a public beta feature of Team and Enterprise plans. With the failed session archived or deleted, start the runner (the process on your host that executes sessions) again and start a new session on the other repository. Skip the first step and the runner can pick up the failed session in place of the new one.